**Q: Options for `/corporate-legal:cold-start-interview`?**

The setup skill of the corporate-legal plugin, in Anthropic's claude-for-legal repository, lists four flags in its argument hint:

```
[--redo | --new-deal | --check-integrations | --module [m&a | board | public | entities]]
```

`--redo` runs a full re-interview and overwrites all sections of the practice profile. `--module` takes one of `m&a`, `board`, `public` or `entities` and adds or refreshes that single module. `--new-deal` skips house setup and goes straight to per-deal context, and it applies to the M&A module only. `--check-integrations` skips the interview and re-runs only the check of what is connected. Because `--redo` overwrites every section, `--module` is the narrower choice when only one practice area has changed.